"Where is the switch?" asks a developer at a furniture-design studio. Her product runs directly on Claude Platform, and she has searched the settings for a way to start logging views of her data by Anthropic staff.

With Enterprise Frontier Safeguards (EFS) or Enterprise Data Controls (in beta on Claude Platform), she doesn't enable that log herself. The feature is Access Transparency, and on Claude Platform or Claude Models on Google Cloud (Anthropic managed) it comes on automatically for a workspace when any one of these happens there:

* EFS is turned on.
* A customer-managed key is attached.
* Anthropic Human Review, in which a small Anthropic team reviews what automated safety monitoring finds, is turned off.

Activation happens one workspace at a time and can't be turned off. On Claude Models on Google Cloud (Anthropic managed), using EFS is the only way to turn Anthropic Human Review off.